# Removing a Plugin's installation setting in the Claude API

In a Claude Enterprise organization, a Plugin owned by the organization can carry installation settings of its own at two levels: one for the whole organization, and one for each RBAC Group, a group of members with its own ID. Beneath both sits the default installation setting of the marketplace that the Plugin belongs to. The Plugins API removes one of the Plugin's own settings through the Remove Plugin Installation Setting endpoint:

```
DELETE /v1/organizations/plugins/{plugin_id}/installation_settings/{target}
```

Two path parameters say what is removed. `plugin_id` is the Plugin's ID, which starts with `plugin_`. `target` names whose setting goes away, and it takes one of two forms: the literal word `organization` for the organization-wide setting, or an RBAC Group's ID, which starts with `rbac_group_`, for the setting of that group. Each call addresses a single target.

What follows depends on the form. After the `organization` target is removed, the Plugin goes back to its marketplace's default installation setting. The groups' settings are untouched, so any RBAC Group that had its own setting still has it. After a group's setting is removed, the members of that group fall back to the Plugin's organization-wide setting, or to the settings of other groups they belong to.

Only Claude Enterprise organizations have the Plugins API, and this endpoint with it. Claude Platform (Claude Console) organizations cannot use it, and neither can organizations with HIPAA readiness enabled.